**Shopping agents on Claude: reported retail results**

"Building commerce agents with Claude," an item on the Claude Resources page, reports results from retailers that run shopping agents on Claude. According to Anthropic, those retailers saw carts up to 35% larger. They also saw shoppers who were 60% more likely to complete a purchase. The 35% figure is an upper bound, stated as "up to."